A customer support supervisor's draft of the weekly note opens with a long, warm paragraph about how hard everyone worked, and it contains no numbers. His manager sends it back and asks for something tighter.

The internal-comms skill in Anthropic's anthropics/skills repository sets limits that address this in its guide to 3P updates, the "Progress, Plans, Problems" format. Each of the three sections should be no more than 1 to 3 sentences, clear and to the point. The content should be data-driven and generally include metrics where possible. The tone should be very matter-of-fact and, in the guide's words, "not super prose-heavy." Applied to the supervisor's draft, the warm paragraph gives way to a few plain sentences per section, with figures from his team's week wherever he has them.